`/resume` and `claude --resume` were improved in Claude Code 2.1.285 for sessions running in the background. They open such a session instead of refusing. A prompt supplied on the command line is sent to that session as its next turn:

```bash
claude --resume <id> "prompt"
```